**Reasoning puzzle: the token count that fell while the service was idle**

*Setup.* Two teams in one organization use fast mode, Claude Platform's higher-output-speed setting, on a platform where it is offered for both Claude Opus 5.5 and Claude Opus 5.6. The search team calls Opus 5.5. The reports team calls Opus 5.6. The search team logs response headers and notices that `anthropic-fast-output-tokens-remaining` dropped between two requests by far more than its own output explains.

*Question 1. What does that header measure?* It reports how many fast mode output tokens remain. Its counterpart for input is `anthropic-fast-input-tokens-remaining`.

*Question 2. Remaining out of what?* The ceilings come in `anthropic-fast-output-tokens-limit` and `anthropic-fast-input-tokens-limit`. Each is a maximum number of fast mode tokens per minute, one for output and one for input.

*Question 3. Could standard-speed traffic have used the tokens?* The fast mode rate limit is separate from standard rate limits, so look at fast mode callers.

*Question 4. Who else is a fast mode caller?* The reports team. On platforms where both models have fast mode, Opus 5.6 and Opus 5.5 share a single fast mode rate limit. A large report generated with Opus 5.6 lowers the count that the search team sees for Opus 5.5.

*Question 5. When does the limit reset?* `anthropic-fast-output-tokens-reset` gives the time for the output limit, and `anthropic-fast-input-tokens-reset` gives it for input.

*Variation.* On Claude Models on Google Cloud (Google managed), rate limits and quotas are managed by Google Cloud, so both teams take the capacity question there.